Chatbase, a customer support platform that deploys AI agents on channels such as web chat and WhatsApp, tripled its user adoption after integrating Claude. The figure comes from Anthropic's Claude Platform case study on the company, which presents it as a headline result with the wording "Tripled user adoption since integration."